Cache-aware rate limits, announced by Anthropic on March 13, 2025, changed how the Anthropic API counted input for Claude 3.7 Sonnet. Prompt cache read tokens, meaning tokens read from context stored earlier through prompt caching, stopped counting against the Input Tokens Per Minute (ITPM) limit. Developers could therefore tune their caching to get more throughput from the ITPM limits they already had. The Output Tokens Per Minute (OTPM) rate limit was left the same.